Interactive connectors, which show live apps in Claude conversations, take four steps to start using. Go to the Connectors Directory, look for a connector with the "Interactive" badge, connect and authenticate, then start a conversation and ask Claude about something the connector handles. The interactive elements appear automatically when relevant. They are on by default once the relevant connector is enabled, so no additional setup is needed, and they use the same permissions granted when connecting the tool.